**Would raising the retry count in the SDK get our overnight Claude API batch of jobs past a "monthly API usage threshold" error?**

No number of retries will get through. That message means your organization reached the monthly spend cap of its usage tier, and Claude API usage is paused. The HTTP 429 carries no `retry-after` header, so it offers no wait time in seconds to honor. Every further attempt fails until access resumes, whether your own loop sends it or the SDK's automatic retry does. Stop the jobs and queue the remaining work instead. Access returns at 00:00 UTC on the first day of the next month, or sooner if your organization moves to a higher tier.